Claude Opus 5.6 holds the place of current Opus model on Claude Platform, and developers still using the legacy Claude Opus 5.5 should consider migrating to it. Both models cost $4 per million input tokens and $20 per million output tokens. Both also have a 1M-token context window and a 128K-token max output on the synchronous Messages API. The reliable knowledge cutoff differs: October 2026 for Claude Opus 5.6, against June 2026 for Claude Opus 5.5.